**Q: Can I download Anthropic's signing keys once and hardcode them for Claude sign-in token checks?**

No. The keys that sign ID tokens for Sign in with Claude (in beta) rotate, so a fixed copy can stop matching. Your verifier looks for a key whose `kid` (key identifier) and `alg` (algorithm) match the values in the token's header. When none of the keys you hold match, fetch the keys again from the `jwks_uri` in the discovery document and repeat the lookup. If the fresh set still contains no matching key, reject the ID token. Build both branches into your code: a refetch after the first miss, and a rejection when the refetched keys miss too.